**I've checked the session ID, the thread ID and the path three times. What else could make a Claude Managed Agents thread stream return 404?**

Look at your request headers. The Managed Agents thread endpoints are beta-gated, which means they don't exist for a request that lacks the managed-agents beta header. The result is a 404, which is easy to misread as a missing thread.

A 404 on a stream URL comes from a wrong path, a wrong ID, or the absent beta header. You've ruled out the first two, provided your path is `GET /v1/sessions/{sid}/threads/{tid}/stream` and not `/threads/{tid}/events/stream`, which doesn't exist. Inspect the request as it actually leaves your client, add the managed-agents beta header if it's missing, and retry.